Martín Kovac is building a side-by-side comparison of how his recipe-planning agent rewrote its notes over time. The list of changes loads, but the text field of every entry comes back as `null`, and he suspects that the notes were lost.

This is the default behavior of List Memory Versions, a beta endpoint of the Claude API. The `view` parameter decides whether a `memory` or `memory_version` in a response includes its `content`. It defaults to `full` on retrieve operations and to `basic` on list, create and update operations. Martín asks for the text explicitly:

```bash
curl "https://api.anthropic.com/v1/memory_stores/$MEMORY_STORE_ID/memory_versions?view=full" \
    -H 'anthropic-version: 2026-10-21' \
    -H 'anthropic-beta: agent-memory-2026-07-22' \
    -H "Authorization: Bearer $ANTHROPIC_API_KEY"
```

With `full`, a list returns at most 20 items per page, and deleted or redacted versions still have `null` content.